**Am I right that the Spara plugin for Claude has tools for creating and updating things, and isn't just a set of lookups?**

Yes, going by the tool names. The Spara plugin in the Claude Marketplace lists 21 tools, and several are named for creating, updating or proposing changes. Four relate to Spara's AI sales agents: `create_agent_folder`, `get_agent_config`, `list_agents` and `propose_instruction_edit`. Another four relate to channels: `create_channel`, `get_channel`, `list_channels` and `update_channel`. Among those eight, `create_agent_folder`, `create_channel`, `update_channel` and `propose_instruction_edit` are the ones whose names go beyond getting or listing. The marketplace page gives the tools by name only, without parameters or descriptions.